Every time Priya, a platform lead, fixes something in her team's shared Claude Code tooling, she zips the folder and posts it in chat. Half of her twelve engineers are still running a copy from three fixes ago.

Her tooling is a Claude Code plugin, a directory of skills, agents, hooks, and MCP servers that loads as one unit, and the better fit for a team is listing it in her own marketplace. Each teammate adds Priya's marketplace once and installs the plugin by name. They then receive her updates, so she can stop circulating archives. One manifest field matters here: if `version` is set in the plugin's `plugin.json`, users stay on that version until she changes it. Sending a directory or `.zip` directly remains a valid option, but it suits a few people rather than a team that needs to stay current.